While pruning dependencies for a live-auction captioning service, a developer finds an adapter package that no module imports. The commit history says someone added it long ago so that requests to Claude could travel over aiohttp. He wonders whether deleting it will break the service.

The package is `httpx-aiohttp`, and the service has just moved to the `anthropic` Python SDK 1.x. In 1.x the aiohttp transport ships inside the SDK, and the `aiohttp` extra installs only `aiohttp`. A pin on `httpx-aiohttp` that exists only to make `DefaultAioHttpClient()`, the SDK's aiohttp-backed HTTP client, work can be removed. The requirement that remains is:

```text
anthropic[aiohttp]>=1,<2
```

The removal is conditional on that being the pin's only purpose, so he searches the repository for `httpx-aiohttp` and `httpx_aiohttp` first. `anthropic.DefaultAioHttpClient` itself is unchanged in 1.x.